**`hover` (Claude Messages API browser toolset)**

`hover` is a browser toolset action in the Claude Messages API that moves the cursor to a coordinate or an element without clicking. Because its `target` is a `BrowserClickTarget`, it accepts either a viewport coordinate or an element reference. The input, `BrowserHoverInput`, also has an optional `tab_id`. Hovering over a referenced element looks like this:

```json
{"target": {"type": "ref", "ref": "ref_7"}}
```